# Decision guide: which part of the Excel Demo fits your goal?

Anthropic's Excel Demo for the Claude Agent SDK has an Electron desktop application powered by Claude and a set of Python example scripts in its `agent/` folder. Where to begin depends on what you want to see.

| Your goal | Where to begin |
|---|---|
| A new workbook built to your own requirements | The application's spreadsheet generation |
| Insights from a spreadsheet you already have | The application's data analysis |
| An example of multiple sheets with summary statistics | `python create_workout_tracker.py` |
| An example of formulas with data validation | `python create_budget_tracker.py` |

**You can describe what you need but have no file yet.** Let Claude generate it. From your requirements it creates complex spreadsheets, which can include Excel formulas and calculations with automatic recalculation, several related sheets in one workbook, and headers, colors, borders and other formatting.

**You already have the data.** Generation is only part of the demo. It also analyzes existing spreadsheets, manipulates their data and extracts insights.

**You want a multi-sheet example in Python.** Run the Workout Tracker script from `agent/`. It creates a fitness log whose summary statistics are automatic.

**You want a finance example in Python.** The Budget Tracker script, also run from `agent/`, creates a financial tracking spreadsheet that combines formulas with data validation.

**You need something to ship to customers.** No part of the demo fits that goal as it stands, because it is intended for local development only and should not go to production or be used at scale.